Sometimes a Claude Managed Agents session has to authenticate a CLI, an SDK or a plain API request that has nothing to do with MCP. The platform can supply such a secret while code in the session's sandbox handles only a stand-in value, with the true secret swapped in when traffic goes out. The secret stays hidden from the sandbox unless the remote service returns it. This behavior comes from storing the secret in a vault, the platform's credential store, as an `environment_variable` credential.